# Design note: why grant access doesn't end instantly

With workload authorization grants (beta), a self-hosted Claude Managed Agents server trades a signed grant for an OAuth token that an agent uses to call an MCP server. Two properties of those tokens shape every cutoff procedure.

First, an issued token can work until it expires, even after revocation. Second, the servers reuse a session's token until it nears expiry, for an hour at most, so a session can miss authorization server changes during that window.

No single action therefore ends access. The procedure layers four:

1. Removing the MCP server's entries and toolsets from the agent, and from each subagent that any of its versions lists, makes new calls under the grant fail. A call already running can still finish.
2. The authorization server refuses the agent and those subagents and revokes their tokens.
3. The servers restart. Until all of them have, a held token works again if the entry returns.
4. Any other vault credential for that MCP server is revoked where it was issued.

The `wag` credential and its vault stay in place. Deleting or archiving either one makes running sessions call the MCP server with another credential or none. The procedure also stops only the agent. Its author can still use other allowed agents.

The same delay applies when the signing key leaks. The operator immediately follows each leak rule for the agent identity issuer setup, where receivers include authorization servers, and has each authorization server revoke the agents' tokens. Those revoked tokens can keep working until expiry.